**I'd like to move skills into a bucket on the same day we upgrade self-hosted Claude Managed Agents to 0.20.0. If it goes badly, I'll just start 0.18.0 again. Reasonable?**

Hold off on the bucket. The `skills.store` setting is what keeps skills in a bucket, and after your servers have run with it, release 0.18.0 and all earlier releases no longer start on that database. Your plan to restart 0.18.0 against the same database would fail.

Do the two steps separately. Upgrade without `skills.store`, run 0.20.0 until you're certain you're staying on it, and only then begin storing skills in the bucket.